**Q: I want a Claude Files API upload to expire after ten minutes, and maybe extend that later if the user is still working. Possible?**

Neither part is allowed. The upload parameter `expires_in_seconds` accepts a whole number of seconds from 3,600 (1 hour) to 7,776,000 (90 days), so ten minutes falls below the minimum. The countdown starts at the upload, and the expiry can't be changed afterward, so you can't extend or shorten it.

Choose the lifetime when you upload. The shortest option in Python (Anthropic SDK 0.124.0 or later) looks like this:

```python
import anthropic
from pathlib import Path

client = anthropic.Anthropic()
client.files.upload(file=Path("report.pdf"), expires_in_seconds=3600)
```

Leaving the parameter out gives a file that persists until you delete it.